A second-year graduate student in a microbiology lab has a thesis plan that assumes every experiment will work. Her committee asks what she will do when one of them fails, and she has no answer written down.

Anthropic's Bio-Research plugin, kept in the knowledge-work-plugins repository on GitHub, includes guidance for this gap. Its scientific-problem-selection skill has a reference file titled Skill 6, "Adversity Response Planning", subtitled "The Adversity Feature". The file is `bio-research/skills/scientific-problem-selection/references/06-adversity-planning.md`. Its stated purpose is to help researchers prepare for inevitable project crises and reframe them as opportunities, on the grounds that almost every project meets a crisis or sharp turn. The student can use the plugin with Cowork or install it directly in Claude Code, then work through the skill's four-phase workflow to produce a written Adversity Playbook.